`W/OUT` and `Δ` appear in the results of a two-arm `claude plugin eval` run in Claude Code, where each case runs with the plugin and again without it. `W/OUT` belongs to the no-plugin baseline, and `Δ` compares the plugin's runs against that baseline. For a case affected by a run that ended on an API error, such as a rate limit or plan usage limit, both values print as `—`.